A mobile developer on a fitness-tracking app needs an agent to investigate a bug in the exact code that shipped last month. Each session, however, opens on the repository's default branch, where that code has since changed.

The optional `checkout` field on a `github_repository` resource in Claude Managed Agents (beta) controls what gets checked out. When it is omitted, the repository's default branch is used. It accepts two shapes: a branch, written `{"type": "branch", "name": "main"}`, or a commit, written `{"type": "commit", "sha": "..."}`.

To study the shipped version, the developer puts the release commit's SHA in place of the dots in this Python `resources` entry:

```python
{
    "type": "github_repository",
    "url": "https://github.com/org/repo",
    "authorization_token": "ghp_your_github_token",
    "checkout": {"type": "commit", "sha": "..."},
}
```

For work on a feature branch, the branch shape with that branch's name does the job. C# and Go spell the field `Checkout`.